**Q: Our finance scripts still hit `usage_report/messages` and `cost_report`. Will they survive a move to Claude on AWS or Google Cloud?**

Mostly not. On Claude Platform on AWS, both legacy reports are missing. On Claude Models on Google Cloud (Anthropic managed), `GET /v1/organizations/usage_report/messages` is available, but there is no legacy cost report. What both platforms share is the usage and cost analytics API (beta): `GET /v1/organizations/analytics/usage` for token and request counts and `GET /v1/organizations/analytics/cost` for spend. With curl, each request needs `anthropic-beta: analytics-usage-cost-2026-08-24`. These endpoints only reach dates on or after 2026-01-01 and within the last 456 days, and one request spans at most 31 days. On AWS, a request covers only the workspaces in its endpoint's region.